**Q: Which Claude models at Montgomery County Food Bank, and for what?**

The Claude customer case study describes a split between two models. Claude Opus 5.5 handled most of the food bank's daily tasks, while Claude Fable 5.1 took on the hardest strategy and data problems. The work itself spanned the organization rather than one department: the Texas food bank used Claude for sourcing food, scheduling its delivery fleet, donor stewardship and strategic planning. The team grouped these uses into three areas, which were lowering the cost of getting food to neighbors, using data to decide where to invest, and caring for donors.